People who keep their time, projects, budgets and invoices in Harvest can track that time and review those records from inside Claude. The marketplace entry that provides this describes itself in one line: "Track time and review projects, budgets and invoices in Harvest without leaving Claude." It appears in the Claude marketplace as a plugin under the name Harvest.